**The extension specification document in MCP**

An official Model Context Protocol (MCP) extension is a versioned specification document kept in an extension repository, a repository with the `ext-` prefix in the `modelcontextprotocol` GitHub organization. SEP-2133 (created 2025-01-21) set two writing rules for it. The document MUST use the same language as the core specification, namely BCP 14, RFC 2119 and RFC 8174, and it SHOULD be worded as if it were part of the core specification. SEP-2133 is a Final historical record, and the current MCP specification is authoritative.